**What is a "connection ID" in Claude Linked billing?**

*The term keeps turning up, and I can't tell whether I create it or Anthropic does.*

You receive it. Linking a customer under Linked billing (Claude Platform OAuth, currently a Beta Service) includes a code exchange, and that exchange returns both the customer's OAuth tokens and a connection ID. The connection itself is a record: it ties the customer's Claude organization to one of your user profiles, and the ID identifies that record.

You need to have these values in hand before calling Claude with the customer's own credential, the access token that can bill only that customer. Because the service is in beta, its parameters and behavior may change.